Covered Models appear as a condition on the zero data retention status of token counting, the Claude Platform feature that estimates input tokens before a request is sent. The status reads Eligible, followed by the qualifier that restrictions apply to Covered Models. Token counting is therefore eligible for zero data retention, but not unconditionally. The status concerns the endpoint `/v1/messages/count_tokens`, which is separately eligible for HIPAA readiness.